**Email to a client: your bookstore's agents and what you will have to run**

Hello Marek,

You asked two things after our call: whether Anthropic has published anything close to what your bookstore needs, and how much of the system your staff would operate.

On the first, yes. Claude Platform has a set of in-depth production guides for common use cases, currently ticket routing, customer support agents, content moderation, legal summarization, and commerce agents. The commerce agent guide is yours. It is built on an open-source blueprint covering shopping agents and merchant agents, so both agents you described fall within it.

On the second, the blueprint leaves the choice open, since it runs on each of the three paths for building with Claude. Starting with the one that gives you the most control and ending with the one that offloads the most to Anthropic, they are the Messages API, the Claude Agent SDK, and Claude Managed Agents.

If control matters most to you, take the Messages API. Your developers would then write the agent loop, which is the cycle that moves the agent through a task, and they would run their own tools and infrastructure.

You told me, though, that nobody on your staff wants to look after a runtime. That points to the far end, Claude Managed Agents, where Anthropic hosts the runtime, the agent loop, and tool execution for you. The Claude Agent SDK would leave you operating the process, so I have set it aside.

My recommendation is the commerce blueprint on Claude Managed Agents. Tell me if you agree and I will draft the schedule.

Best,
Dana